Contacting the Anthropic account team is the first step for an organization that doesn't yet have the self-hosted version of Claude's managed agents. Access, once granted, is tied to a Claude Console organization, and members of such an organization sign in to the Claude Console and switch to it. The product gated in this way is self-hosted Claude Managed Agents.